Lena, a mobile developer, wants Claude to notice where a requirements document and a technical specification disagree. So far she has discussed the requirements in one workspace, the specification in another, and the planning meeting notes in a separate chat.

Those files belong together in a single project in the Claude app. A project is a self-contained workspace with its own knowledge base, the collection of uploaded documents that each conversation in the project can access automatically. Keeping related files in the same project helps Claude draw connections between them. Lena opens one project for the feature, clicks "Add" or "+" under "Context" or "Files", and uploads the requirements document, the specification and the meeting notes, each with a descriptive name. She then starts a chat inside that project and asks Claude to compare them.